**Watching an EFS bucket for Safety Cases and Safety Notices**

Under Enterprise Frontier Safeguards (EFS) on Google Cloud, a beta that Google calls Preview, a platform offering Claude to its end customers keeps retained data in a Cloud Storage bucket in its own project. A bucket created with `contents` set to `records_transcripts_cases` holds three kinds of material: records, which are encrypted copies of prompts and responses; Safety Cases; and readable text copies of flagged prompts and responses.

These kinds are encrypted differently. A platform that adds its own optional encryption key controls access to the records with it. The Safety Cases and readable copies rely on the bucket's own encryption, and the platform's key does not protect them.

So that no Safety Case awaiting review and no Safety Notice is missed, the platform puts Pub/Sub notifications on every EFS bucket. After enabling the Pub/Sub service in the bucket's project, it creates two notifications that differ only in prefix:

```bash
gcloud services enable pubsub.googleapis.com --project=BUCKET_PROJECT_ID

gcloud storage buckets notifications create gs://YOUR_BUCKET \
  --topic=efs-cases --event-types=OBJECT_FINALIZE \
  --object-prefix=review-cases/ --project=BUCKET_PROJECT_ID

gcloud storage buckets notifications create gs://YOUR_BUCKET \
  --topic=efs-cases --event-types=OBJECT_FINALIZE \
  --object-prefix=review-notices/ --project=BUCKET_PROJECT_ID
```

Both point to the same topic, `efs-cases`. From then on, any file created or updated under either prefix produces a message there. One more piece turns messages into alerts: a Pub/Sub subscription, which the platform creates for its ticketing system or on-call tool.